# Questions about what the Claude Code `/` menu contains

**How do I see which commands I can use?**
Type `/` at the start of a message in a Claude Code session. The command menu opens, and any letters you type afterward filter it. A command is recognized only at the beginning of your message.

**Does the menu show every command that exists?**
No. Most commands that aren't available to you are omitted. One example of an unavailable command is `/subtask` when agent view is turned off. Typing out an unavailable command and submitting it yields either "Unknown command" or a message stating why you can't use it.

**Is everything listed also everything I can run?**
Not quite. A few commands that you can run, such as `/heapdump`, are hidden on purpose. Claude Code lists such a command only after its complete name has been typed, and submitting the complete name runs it.

**What do I see when the filter finds nothing?**
Claude Code shows `No commands match "/name"`.

**Where do commands come from besides Claude Code itself?**
MCP servers are one origin. A server using MCP, the Model Context Protocol, can expose prompts, and those prompts appear as commands in Claude Code. Run `/mcp` to set up the servers a project needs. Skills are another origin, and they let you create your own commands.